**Models, agents and SDKs: a map of the Claude API**

Code can use the Claude API at `https://api.anthropic.com` in two broad ways. It can talk to a Claude model directly, or it can run agents on managed infrastructure.

Direct model interaction is the job of the Messages API. A program sends its messages to `POST /v1/messages` and carries on a conversation with Claude. The Messages API reference, at `https://platform.claude.com/docs/en/api/messages/create`, holds the complete API specification for these calls.

Claude Managed Agents is the second route. Its reference is made up of three groups of endpoints, all of them in beta:

- **Agents** define reusable, versioned agent configurations (`POST /v1/agents`, `GET /v1/agents`).
- **Sessions** run stateful agent sessions in managed cloud sandboxes (`POST /v1/sessions`, `GET /v1/sessions/{id}/events/stream`).
- **Environments** configure sandbox templates for those sessions (`POST /v1/environments`, `GET /v1/environments`).

A client SDK is a language library for calling the API. Anthropic publishes SDKs for eight languages: Python, TypeScript, C#, Go, Java, PHP, Ruby and Rust. Among these, the Rust SDK is marked as beta.

The SDKs express the same operation in each language's own style. Given an SDK client named `client`, the TypeScript SDK walks through every Managed Agents session with an auto-paginating loop:

```typescript
for await (const session of client.beta.sessions.list()) {
  console.log(session);
}
```

The equivalent iterator in the Go SDK is `client.Beta.Sessions.ListAutoPaging()`. In both languages the call sits under the beta namespace, and the iteration moves forward only.